**Q: Can I grab a few thousand remote sessions in a single Claude Compliance API call? And does the list start from the oldest?**

No to both. On `GET /v1/compliance/apps/sessions/remote`, which lists cloud sessions for Claude Enterprise organizations, `limit` defaults to 100 and tops out at 500. The default ordering, `order_by=created_at`, is reverse chronological, so the newest sessions come first.

Larger result sets take several requests. Each response has a `next_page` field. A non-null value, such as `page_AAEfMk93cXpYdGxrZXk`, means more results remain, and you send it as the `page` query parameter on the following request. Stop when `next_page` is `null`. Every page counts against the shared Compliance API rate limit and the second budget specific to the remote session endpoints.